**Reference: the tools of the Notion connector**

The Notion connector, listed in the Claude marketplace, comes with 24 tools. Every tool name begins with the prefix `notion-`. The marketplace listing presents them as a single list. The table below sorts them into groups by what their names refer to.

| Group | Count | Tools |
|---|---|---|
| Search and fetch | 3 | `notion-search`, `notion-fetch`, `notion-memory-search` |
| Creating and changing pages | 3 | `notion-create-pages`, `notion-update-page`, `notion-duplicate-page` |
| Comments | 2 | `notion-create-comment`, `notion-get-comments` |
| Databases, data sources, and views | 6 | `notion-create-database`, `notion-query-data-sources`, `notion-query-multiple-data-sources`, `notion-update-data-source`, `notion-create-view`, `notion-update-view` |
| Meeting notes | 1 | `notion-query-meeting-notes` |
| Skills | 5 | `notion-get-enabled-skills`, `notion-update-enabled-skills`, `notion-convert-page-to-skill`, `notion-upload-skill`, `notion-download-skill` |
| Listing pages | 4 | `notion-list-recent-pages`, `notion-list-favorite-pages`, `notion-list-shared-pages`, `notion-list-private-pages` |

Several names are easy to misremember. Page creation uses a plural, `notion-create-pages`, while updating and duplicating use the singular, as in `notion-update-page` and `notion-duplicate-page`. Comments follow the opposite pattern, with the singular `notion-create-comment` and the plural `notion-get-comments`.

Two separate query tools mention data sources, `notion-query-data-sources` and `notion-query-multiple-data-sources`, and the matching update tool is the singular `notion-update-data-source`. Views have one create tool and one update tool. The four page-listing tools share the pattern `notion-list-` followed by recent, favorite, shared, or private and then `-pages`. The largest group in the table covers databases, data sources, and views, and the five skill tools form the second largest.